**`claude_skill_version_created`**

`claude_skill_version_created` is the activity that the Claude compliance feed (`GET /v1/compliance/activities`) records when a new version of a skill is created. Its `skill_version` field is a string holding the number of the new version, and `scope` is "organization", "personal" or "unspecified". The optional fields include `skill_id` and `skill_name`, which identify the skill that gained a version, and `owner_user_id`. A skill that works as a plugin is recorded as `claude_plugin_version_created` instead.